Nobody ever chose a fixed version for a brewery's batch-log plugin, so its developer expects each upload to go out unaided. This time the upload succeeded and the brewers still have the old build.

The Plugins API for Claude Enterprise organizations normally serves an upload to an unpinned plugin once it is stored. Rarely, it stores the upload without serving it, which can happen while a version saved in claude.ai is waiting for its scan. The sign is a `served_version_id` on the plugin that differs from the upload's `id`. Setting that field to the new version serves it, as in this Python SDK call, which requires `write:plugins`:

```python
client = anthropic.Anthropic()

plugin = client.organization.plugins.update(
    "plugin_01Hq3vX8kZcN2mB7pR4tY9wL",
    served_version_id="pluginver_01Jd5sK2nQ8wE4rT6yU1iO3p",
)
```

The call also pins the plugin, so later uploads are stored but served only when chosen, and it cannot be unpinned. With content scanning on, the version must be one members can be served.